**One token, one MCP server**

A token obtained for an agent in a self-hosted Claude Managed Agents deployment should work at the requested MCP server and nowhere else. The authorization server achieves this with an audience accepted only by the server in the request's `resource` parameter. It also keeps the lifetime short and returns no refresh token. The result of trading a workload authorization grant, the deployment's signed JWT, is therefore a short-lived, audience-restricted bearer token.